**Does the Claude Enterprise "Always start with the default model and effort level" switch only affect chat? Also, will people get stranded on an old model after a launch?**

It goes well beyond chat. The switch, which makes new conversations begin on the default model and effort level, works in chat, Claude Cowork, Claude Code, Claude for Microsoft 365, Claude Design, and Claude Science. Roles that set their own default model have the same switch in the role editor. Nobody gets left behind either: sticky defaults upgrade automatically, so when a launch changes the default model, the sticky model moves to the new default.